# The Readiness Page in the Claude for Government Tenant Admin Portal

A Claude for Government tenant contains one or more organizations, and several things must be in place before the people in them can use Claude. The **Readiness** page gathers those things. It shows what is blocking the tenant's organizations from using Claude and where each item gets resolved. Its audience is tenant administrators in two situations: setting up a deployment, or finding out why users in any organization are unable to use Claude.

The page is at **Settings > Readiness** in the tenant admin portal. An administrator normally works through it once during initial setup. After that, the cue to return is a notification dot on the **Settings** menu, which means that a required step is unfinished.

## How a checklist reads

In every checklist, the first unfinished required step explains why it is blocked. It then does one of two things: it offers a button leading to the page where the fix is made, or it names who the step is waiting on, for example **Waiting on Anthropic**. The remaining unfinished steps are under **Also review**, each with its own reason. When people can't use Claude, those steps need checking as well.

## How organizations are shown

Tenant-level checks cover the things that every organization depends on, such as domains, routing rules and billing. Where the organization-level checks appear depends on the number of active organizations. With a single active organization, the checks from that organization's Readiness page join the tenant-level checks in one list. With more than one, a card lists each organization, either marked **Ready** or shown with the step that blocks it.